**What the analyzer owes each proposed change**

The analyzer is the part of an eval hill-climbing loop that reads failures from a Claude-powered app and proposes changes. Each proposal should meet three standards. It cites the traces that motivate it. It describes the behavior at fault and does not paste the content of the failed cases into the prompt. And its scale matches the number of cases showing that behavior. These standards guard against rewriting an entire prompt around a pattern spotted in one failure, which is the most common way to lower the score.